A business reporter in Tokyo is writing about how quickly Japanese companies are taking up AI and wants a growth figure that she can attribute properly.

Anthropic's announcement of the reseller program for the Claude Partner Network offers one. Anthropic said that in Japan alone, the number of enterprises using Claude had increased tenfold since October 2025. It also said that partners in Japan and Korea, the program's two launch countries, had delivered some of the most sophisticated Claude deployments.

To report this accurately, she should keep three details in place. The figure is Anthropic's own claim, it counts enterprises using Claude, and it covers Japan measured from October 2025. The statement about sophisticated deployments is likewise Anthropic's assessment, and it applies to partners in both Japan and Korea.